To enter a meeting in Zoom's full-page Client View, the join call waits until initialization succeeds: `ZoomMtg.join()` is placed in the `success` callback passed to `ZoomMtg.init()`. That init call sets `leaveUrl: window.location.href`, `patchJsMedia: true` and `disableCORP: !window.crossOriginIsolated`. Two preparation calls precede it:

```javascript
ZoomMtg.preLoadWasm();
ZoomMtg.prepareWebSDK();
```

This is the Zoom Meeting SDK sequence shown by `build-zoom-meeting-sdk-app`, a skill in the partner-built Zoom plugin in Anthropic's knowledge-work-plugins repository.